A volunteer who maintains a community library's booking site added an automated security check last week. Today a pull request came through, the check behaved in a way she didn't expect, and she isn't sure where to turn for help.

Her check is the Claude Code Security Reviewer, a GitHub Action that uses Claude to analyze code changes for vulnerabilities. The Support part of the README in anthropics/claude-code-security-review gives two routes for issues or questions. One is to open an issue in the anthropics/claude-code-security-review repository. The other is to check the GitHub Actions logs for debugging information; the README links to GitHub's documentation on viewing workflow run history for this.

She can look at the logs for the run on that pull request, and if they don't settle her question, she can describe the problem in a new issue in the repository.